Tomasz maintains an internal agent for a furniture wholesaler. His code inspects the agent's actions before they happen, and last week that inspection code crashed while the action went ahead anyway. He wants a failure in his own check to stop the action.

Claude Code 2.1.317 added an option for this in the Agent SDK, the kit Tomasz builds his agent on. His inspection code is a hook callback, a function that the SDK calls around an action. The new setting for hook callbacks is:

```
onFailure: "block"
```

With `onFailure: "block"` set, a callback that fails blocks the action instead of letting it run. If Tomasz's check crashes again, the action it was checking does not go through.